**Briefing: where prompt engineering sits within context engineering**

*Subject.* Anthropic's position in "Best practices for prompt engineering for 2026", dated November 10, 2025.

*Main claim.* Prompt engineering is the craft of structuring instructions to get better outputs from AI models. Anthropic describes it as "a fundamental building block within context engineering" and says that the shift toward context engineering does not diminish its importance. A prompt is one part of the larger context that shapes AI behavior, and it works alongside conversation history, attached files and system instructions.

*Where instructions belong.* Some instructions are wanted in every session rather than in every prompt. Anthropic recommends moving those into CLAUDE.md files, skills or other steering methods.

*What techniques cost.* Advanced prompt engineering adds overhead to the context through additional token usage. The guide names three contributors: examples, multiple prompts and detailed instructions. Its advice is to apply a technique when it makes sense and justifies its usage, and it points readers to Anthropic's blog post on context engineering for comprehensive guidance on managing context.

*Standard of quality.* The guide's closing definition reads: "the best prompt isn't the longest or most complex. It's the one that achieves your goals reliably with the minimum necessary structure." Writers are told to start with the core techniques, which are being specific, being clear and providing context, and to use them consistently until they become second nature. Advanced techniques are to be layered in only when they solve a specific problem.